Customers of a ticket booking app complain that search results take too long, and the backend developer suspects the database, which runs on MongoDB Atlas. She needs to know which queries are slow and what to change. The MongoDB Atlas plugin for Claude has a feature for this, named "Optimize performance" in its marketplace listing. The plugin gets three kinds of guidance from the Atlas Performance Advisor: index suggestions, schema recommendations and slow query analysis. Its tool list includes `atlas-get-performance-advisor`. The developer can ask Claude in natural language for the slow query analysis and for the index suggestions. Because the plugin can also create indexes, she can follow up on a suggestion by asking for that index to be created.